**Q: Are there cases where the standard connect token replacement for Claude Enterprise MCP tunnels is the wrong starting point?**

A: There are two. The first is a leak. If the token has leaked, follow the leaked-credential response instead of the routine replacement, and do so even when the tunnel is a research preview tunnel.

The second is an existing research preview tunnel in claude.ai. Read the guidance on upgrading from research preview before you replace anything. You can recognize such a tunnel from its page in claude.ai, where one of these applies:

- It shows a **Beta** badge.
- It shows **Beta token**.
- It has no **Connect tokens** section.

With neither case in play, go ahead with the normal replacement.